A session's history often holds both a tool call and, further on, its result. Acting midway through a replay would start work on calls that later events already closed. The TypeScript reference custom tool loop for Claude Managed Agents (beta) waits for the final replayed state, then acts after each live event:

```typescript
for await (const event of sessions.events.list(session.id)) track(event);
updateTasks();
// ...
for await (const event of stream) {
  track(event);
  updateTasks();
  if (done) break;
}
```

`track` records state and `updateTasks()` starts steps. Duplicates after reconnecting are blocked by `if (tasks.has(key)) continue;`, since `tasks` is never cleared on reconnect.